**Caching was switched on in our app long before the latency search began, so there was nothing to add. What do I write in its row?**

Use the status "not tried" with the reason "already in the baseline", the baseline being your current setup. In the options table of a measured latency search (many changes to a Claude API workload compared on an eval), "not tried" never stands alone and always carries a reason.

Other reasons tied to the workload or the lever are "doesn't apply here", "not available" and "small expected gain". Take care with "not available": confirm it on the lever's freshly fetched documentation page, never on a cached availability list alone, because a skip is the one decision the eval never gets to correct.